# Lookup guide: finding Claude Desktop's files on an SSH host

During an SSH remote session, Claude Desktop runs a remote server and the Claude Code engine on the host, and they write files into the SSH user's home directory. This table starts from what you want to find.

| To find | Look in |
| - | - |
| The remote server's log, socket, or token | `~/.claude/remote/run/<id>/` |
| The remote server itself | `~/.claude/remote/srv/<version>/` |
| The Claude Code engine | `~/.claude/remote/ccd-cli/` |
| Plugins synced from the device | `~/.claude/remote/plugins/<id>/` |
| The record of folders that sessions have worked in | `~/.claude/remote/session-folders/` |
| Files attached to a message | `~/.claude/uploads/<session-id>/` |
| Session transcripts and Claude Code's other data | `~/.claude/` and `~/.claude.json` |

Attached files stay in the uploads folder after the session ends.

Claude Code's MCP server logs have a different location on each operating system. A Linux host keeps them in `~/.cache/claude-cli-nodejs/`, a macOS host in `~/Library/Caches/claude-cli-nodejs/`, and a Windows host in `%LOCALAPPDATA%\claude-cli-nodejs\Cache\`.

One folder is conditional. On a Linux or macOS host where Claude Code can't use its own folder in the host's temporary directory, its temporary files go to `~/.ccd/t/`. Pasted images and background task output are examples. Restarting the host leaves this folder's contents in place.

These paths aren't the only ones that can change. Claude Code and the programs it starts, such as MCP servers, can write to other places in the home directory too.